A QA tester files a bug against an internal tool: the startup log stays empty while the setup script runs, then every line appears at once. On a colleague's newer build of the same tool, the lines stream in one by one. The tool uses the TypeScript Agent SDK, and the script runs as a `Setup` hook.

The Claude Code version explains the difference. Claude Code v2.1.169 through v2.1.203 delivered `SDKHookStartedMessage`, `SDKHookProgressMessage` and `SDKHookResponseMessage` in one batch after a `SessionStart` or `Setup` hook completed. Version 2.1.204 restored live delivery, so these messages reach the stream while the hook is still running.

The fix is an upgrade. The `@anthropic-ai/claude-agent-sdk` package tracks the Claude Code version it bundles, so the tool needs an SDK release with patch number 204 or later. If `pathToClaudeCodeExecutable` points to a separately installed `claude` binary, that binary is the one to update.